A request to build SQL queries, APIs, pipelines or regex interactively counts as data and query building, and it maps to `data-explorer.md`. Choices about color, typography, spacing, layouts or components are visual design decisions, handled by `design-playground.md`. Work on knowledge gaps, scope mapping or concept maps falls under learning and exploration, which is the role of `concept-map.md`. These templates come with Anthropic's `playground` skill in the claude-plugins-official repository.